**We run Claude Desktop on 3P against the Claude API with a plain API key. Server-managed settings only matter if people sign in, right?**

No, an API key triggers the lookup too. When the Claude API is the inference provider for Claude Desktop on third-party (3P), Code sessions ask Anthropic for the server-managed settings of the organization that owns the credential. That happens for all three kinds of credential:

* an API key in your configuration
* an API key supplied by a credential helper
* **Sign in with Claude Console**

If the organization that owns your key has server-managed settings, Claude Code treats them as the administrator policy and by default ignores Claude Desktop's managed policy values. Set `parentSettingsBehavior` to `"merge"` in those server-managed settings to keep the values.